**Q: We're about to run a lot of Claude Managed Agents sessions. How do I see what each one cost, and what rate limits or cleanup habits should I know about?**

`GET /v1/sessions/:id` returns the session's `usage`, which reports input, output and cache tokens, `list_cost` in whole cents, and `active_seconds`. The CMA API reference in Anthropic's launch-your-agent skill advises reading it after each run.

Rate limits apply per organization: 300 creates per minute and 1,200 reads per minute.

For cleanup, the same reference advises archiving the sessions you're done with and never leaving one in the `running` status. A session cannot be archived while it is running, so interrupt it first.